**Three 2-pixel values around a focused Claude button**

The number 2 appears three times when a sign-in or Linked billing button of Claude Platform OAuth (a prerelease Beta Service) shows focus. `outline: 2px solid var(--claude-button-text)` draws the line in the text color, `outline-offset: 2px` sets it out from the button, and `box-shadow: 0 0 0 2px var(--claude-button-fill)` adds a ring in the fill color. On the light button that means a `#141413` outline with a `#FFFFFF` ring; on the dark button, `#FAF9F5` with `#141413`. All three declarations live in `.claude-button:focus-visible`.